A chocolate maker's developer compares two numbers after a labeling run on Claude projects: the script's own tally of changes and the entries recorded on the platform. The platform's count is one short.

The entries come from the Compliance API Activity Feed. Each Admin API project tag request (beta, header `ce-project-tags-2026-10-09`) that changes something adds one activity. Its `type` is `claude_project_tags_updated` when tags, the key-and-value labels on a project, are set or removed, and `claude_project_tag_key_values_updated` when a value is added to a tag key's list.

The script's log shows a `503` error during the run, which may explain the gap. If a request returns `503` but did make the change, the feed might have no activity for it. Calling `GET /projects/{claude_project_id}/tags` for that project shows which tags it holds.